Running Delete project through the Compliance API ends some, but not necessarily all, of a project's scheduled tasks. For a Claude Enterprise project in claude.ai's new projects experience, the tasks that the delete does not end can keep running after the project is removed. Such a task can be deleted in claude.ai by the user who owns it.